Someone whom Google has stopped from reaching the Claude Console for Claude Models on Google Cloud (Anthropic managed) depends on the administrator, who removes the block by allowing the app in the Google Admin console. The stopped person may see a note from that administrator, or an option for requesting access. The Google page that shows this is titled "Access blocked", and it displays an error code such as `admin_policy_enforced` or `access_not_configured`.